Claude Cowork moved to an earlier point in the work of Kate Hostetler's team at Miro, according to her account in an Anthropic customer Q&A. Hostetler, a Senior Product Marketing Manager, said the team reaches for it less as the last step in a process, meaning cleaning up and formatting. They use it more as the first step, when they are figuring out how to approach an ambiguous project and there is nothing to draft yet.